**Q: For diligence, shouldn't I just tell Claude to extract everything from every document? More coverage seems safer than narrowing it down.**

Extracting everything tends to bury what matters. Three choices make a Claude Cowork diligence prompt more useful.

First, have Claude categorize the data room by document type before extracting. Extraction then runs only on the material contracts, and the issues list isn't buried in noise.

Second, name the provisions. Change-of-control, assignment, and consent are the terms a deal triggers, so asking for them gives you an actionable index instead of an exhaustive one.

Third, require a citation for every entry. The deal team can click through to the source document and section and verify each finding before it goes into the summary.